**Q: All my Claude messages look like `"content": "Hi there!"`. Where do I put `cache_control` in that?**

You can't put it there. That plain string is the shorthand form, and it can't carry a prompt cache breakpoint (the marker telling Claude to cache the work up to that point). Breakpoints attach to blocks, so you need the longhand form, where `content` is a list of blocks. In Python:

```python
# Shorthand - can't add cache breakpoints
user_message = {"role": "user", "content": "Hi there!"}

# Longhand - required for cache breakpoints
user_message = {
  "role": "user",
  "content": [
    {
      "type": "text",
      "text": "Hi there!",
      "cache_control": {"type": "ephemeral"}
    }
  ]
}
```

"Hi there!" only illustrates the shape. It's far too short to be cached, since caching has a model-dependent minimum length (4,096 tokens for Claude Haiku 4.5).